Planning an upgrade calendar for Claude usage billed through AWS Marketplace takes only one set of dates. The day a model is deprecated or retired on the first-party Claude API is the date to plan around, and a newly released model usually arrives on the same day in both places. This alignment is a property of Claude Platform on AWS, the offering that Anthropic operates; for the dates themselves, check Model deprecations.